Someone whose Zoom MCP calls fail on a missing token, an absent scope, an empty search, a wrong endpoint or a bad argument has a reference to turn to inside the partner-built Zoom plugin for Claude. That plugin, kept in Anthropic's anthropics/knowledge-work-plugins repository on GitHub, has a skill called zoom-mcp, and the skill carries a troubleshooting guide that sorts problems into authentication, scope, search and retrieval, connection, and parameter and call-handling categories. The guide's title is "Common Errors — Zoom MCP Server".